**After a Zoom Probe SDK upgrade, my understanding is that one successful diagnostic run isn't enough, and I should also test stopping early. Correct?**

Correct. The Zoom plugin for Claude, a partner-built plugin in Anthropic's knowledge-work-plugins repository, has a safe upgrade checklist for the Probe SDK that says to "Validate both full diagnostic completion and early stop path." A run that finishes and a run that is halted partway each need a test. The checklist also has a breadth requirement: validate all renderer targets in your browser matrix, the set of browsers you test against. Checking one renderer target in a single browser falls short of that step.